`COMPOSE_PROJECT_NAME` and its companion `COMPOSE_FILE` describe a customized Docker Compose stack when you roll back self-hosted Claude Managed Agents. Export `COMPOSE_PROJECT_NAME` if the stack has a custom project name. Set `COMPOSE_FILE` if the stack uses extra Compose files, and put every file in it, which includes `docker-compose.yml` and any `docker-compose.override.yml`:

```bash
export COMPOSE_FILE=docker-compose.yml:docker-compose.egress.yml
```

Both belong in the terminal where you run Compose commands, before the new stack is replaced.